A freelance consultant named Tomasz has taken on a new client, a pet supplies brand that has advertised on Amazon for years. The client sends an export of the ad account and asks where the room for improvement is.

The `amazon-ads-account-audit` skill fits this request. It is one of the 12 skills in Amazon Ads Optimizer – Automations.app, a plugin in the Claude marketplace on claude.com. The listing says that the skill reviews an Amazon Ads account export to identify measurable opportunities across four areas: campaign types, budgets, targeting and retail readiness. Its input is the export, which Tomasz already holds. He adds the plugin with "Add to Claude" on its marketplace page and supplies the client's export for the review.